To point a Claude request on Google Cloud at another model, you edit either the URL or the body, depending on the offering. If the edit happens in the path segment below, you are working with Claude Models on Google Cloud (Google managed), which uses Agent Platform prediction endpoints.

```text
.../publishers/anthropic/models/{model}
```

If the edit happens in the `model` field of the request body, just as it would on the Claude API, the offering is Claude Models on Google Cloud (Anthropic managed).